Finished and in-progress captions are stored separately in the Zoom plugin's React `LiveTranscription` component, yet the panel displays them as one time-ordered list. To build it, this Zoom Video SDK for Web sample converts the values of the interim Map with `Array.from(interimMap.values())`, places them after the spread `transcriptions` array, and compares entries by `timestamp` so that earlier ones come first. The result is held in the constant `allTranscriptions`.

```typescript
const allTranscriptions = [...transcriptions, ...Array.from(interimMap.values())]
  .sort((a, b) => a.timestamp - b.timestamp);
```